**Q: Our shared Anthropic Python client has `BetaAutoResumeMiddleware(max_resumes=3)`. One endpoint needs a different limit and another needs no resuming at all. I assume that means three separate clients?**

One client covers all three cases. `BetaAutoResumeMiddleware`, which sends follow-up requests to finish turns that stop early, can be adjusted per call in the Anthropic Python SDK.

For the endpoint that needs other limits, add another `BetaAutoResumeMiddleware` with `client.with_middleware()`. When more than one is present, the last one added applies, so the new instance's limits take effect for that call.

For the endpoint that shouldn't resume, pass `resumption={"type": "disabled"}` on the call. That turns auto-resume off for that call only, and the rest of your traffic keeps the three-resume limit.